**We generate domain lists for our Managed Agents web tools from a spreadsheet. What size limits should the script enforce, and do repeats matter?**

Check three things before sending an `allowed_domains` or `blocked_domains` list for `web_search` or `web_fetch` to Claude Managed Agents. First, the list must contain between 1 and 64 domains. Second, every domain must be 1 to 255 characters long. Third, no domain may show up twice in the same list, so deduplicate the spreadsheet output.

For the duplicate rule, `www.example.com` and `example.com` are treated as two distinct domains, which means listing both is permitted. The same rules govern allow lists and block lists, and a request that violates any of them is rejected by the API.